Getting future Google Drive cleanups to follow the same folder names and file categories is a matter of storing the prompt with those preferences written in. In Claude in Chrome, you ask Claude to save it as a skill, named something like drive-organize, and next time you type "/" and pick it. The classic side panel does this differently: there the prompt is kept as a shortcut, created with the shortcut icon below the prompt.